`aws iam enable-outbound-web-identity-federation` turns on outbound identity federation in an AWS account, which lets AWS confirm to Anthropic that the account is yours. It is the first command to run when you use the AWS CLI to request zero data retention (ZDR) access for your end customers (your company's customers) on Amazon Bedrock.

```bash
aws iam enable-outbound-web-identity-federation
```

If AWS responds with a `FeatureEnabled` error, federation is already on in that account.